The choice of hash function is left to the platform when it attaches a hashed email address or a hashed name to a Claude API user profile (beta). Anthropic names no required algorithm and handles each result as an opaque string, with a length limit of 1 to 255 characters. The hashing happens on the platform's side before the call to `POST /v1/user_profiles`. The email result is sent as `email_hash` and the name result as `name_hash`, both within the `external_user_details` object.